**Q: Fast mode vanished after we moved Claude Code behind an LLM gateway. Doesn't everything follow `ANTHROPIC_BASE_URL`?**

Not the fast mode availability check, which calls `api.anthropic.com` directly. When that check fails, is intercepted, or is skipped because there's no Anthropic credential, `CLAUDE_CODE_SKIP_FAST_MODE_NETWORK_ERRORS` or `CLAUDE_CODE_SKIP_FAST_MODE_ORG_CHECK` restores fast mode.

Include one if your organization uses fast mode and any of these applies:

- Developers authenticate with `ANTHROPIC_AUTH_TOKEN` alone.
- They use a gateway-issued key in `ANTHROPIC_API_KEY` or from an `apiKeyHelper` (a command that fetches the key).
- Your network blocks or intercepts direct requests to `api.anthropic.com`.

Which of the two variables is right depends on your configuration.